**Making an SDK agent follow a project's conventions**

A developer who embeds an agent in an existing codebase usually wants it to respect that project's conventions. The Claude Agent SDK handles this by reading three things from the project: its CLAUDE.md file, its skills, and its filesystem hooks. In TypeScript, passing `settingSources: ["project"]` to `query()` pulls them in from the current directory, and Python's equivalent is `setting_sources=["project"]`.

```typescript
import { query } from "@anthropic-ai/claude-agent-sdk";

for await (const message of query({
  prompt: "Find and fix the bug causing test failures in the auth module",
  options: { settingSources: ["project"] }
})) {
  if (message.type === "result") console.log(message.subtype);
}
```